Does taking one Claude API discount mean giving up another? For batching and caching, it does not. A job that repeats the same context across many requests and has no deadline pressure can receive both reductions at once, at a cost significantly below that of standard calls. The features involved are the Batch API and prompt caching. Cache read rates vary between models. Sessions in Claude Managed Agents cannot be batched and get only the caching side.